**Q: Two things for a subagent in the TypeScript Agent SDK: how do I cap how long it keeps going, and how do I stop it from blocking everything else?**

Both are optional fields on `AgentDefinition`, the type that configures a subagent. For the cap, set `maxTurns` to the largest number of agentic turns the agent may take before stopping. A turn here means one API round-trip, so the limit counts round-trips. To avoid blocking, set the boolean `background` to `true`, and the agent runs as a non-blocking background task when it is invoked.

```typescript
const indexer = {
  description: "Use this agent to catalog the repository",
  prompt: "You catalog modules and their exports.",
  maxTurns: 10,
  background: true
};
```